A designer at a fast-growing delivery startup has a logo file, a company name and nothing else to go on. The agency's rulebook keeps slipping, and colleagues on other continents are each guessing at the look. She wonders whether other companies have lived through the same wait.

Chelsey Susin Kantor, co-founder of brand.ai, described that experience in Anthropic's case study on her company. "At my previous company, we waited almost two years for our agency to create a brand book," she said. A brand book is the agency-made document of brand guidelines. In the meantime, she recalled, exhausted teams worked around the clock across time zones, "armed with nothing but a logo and a name," trying to keep some thread of consistency. The case study uses her story to show the problem that brand.ai's Claude-powered platform targets by replacing static guidelines with a dynamic system.